Claude's Messages API, which gives direct prompting access to models, reaches beyond the Claude API itself. AWS accounts for three of its platforms: Amazon Bedrock, Amazon Bedrock (bedrock-runtime) and Claude Platform on AWS. Google Cloud accounts for two: Claude Models on Google Cloud (Anthropic managed) and Claude Models on Google Cloud (Google managed). Microsoft Foundry is the remaining one. All models are available on each of these platforms.